Auto mode turns can fail on older releases of Claude Desktop on 3P once February 16, 2027 arrives and Claude Code's built-in safety check, the review used when the provider offers none, has ended. Preventing this takes an update ahead of that date. Where administrators install Claude Code on SSH hosts themselves, the hosts come first. Every device then needs Claude Desktop 19.9903.1 or later.